**Our Docker image runs Anthropic's `ant` CLI on a server. A teammate suggested running `ant auth login` once while we build it. Good idea?**

No. `ant auth login` is the interactive sign-in, and it is intended for local development and scripting on your own machine. A container on a server is a non-interactive workload, and for those (CI, servers and containers) you should use Workload Identity Federation instead.

The `ant` CLI supports several credential sources: interactive sign-in, API keys, named profiles and Workload Identity Federation. Your teammate can keep using `ant auth login` to call the Claude API from a laptop, while the image authenticates through Workload Identity Federation.